Tom is the first in-house lawyer at a startup, and he handles each launch by instinct. No checklist exists. Setting up the Product Counsel Plugin (product-legal) from Anthropic's claude-for-legal repository, he worries that it will credit him with a tidy process he has never followed.

The plugin's cold-start-interview skill, which writes a practice profile describing how the legal team works, rules that out. Its instruction to Claude is "Don't invent a framework they don't use." A review framework here means the categories checked on every launch. If a team freestyles every review, Claude is to capture exactly that, in the words "reviews are ad hoc, no formal checklist."

Structure is not lost by recording this. The plugin's launch-review skill can offer it later, so Tom's profile can describe his practice as it stands today.